The settings page of a PHP blogging plugin crashes with `Error: Unknown named parameter $betas` after its author upgrades to the PHP SDK for Claude API version `2026-10-21`. The failing line lists Claude models with a beta header.

`$client->models->retrieve()` and `$client->models->list()` no longer take `betas`, and `Anthropic\Models\ModelRetrieveParams` and `Anthropic\Models\ModelListParams` have dropped the property. Beta headers are sent through the same methods on `$client->beta->models`:

```php
// Before
$page = $client->models->list(betas: [$beta]);

// After
$page = $client->beta->models->list(betas: [$beta]);
```

Calls that remain on `$client->models` need a look too if they pass arguments by position. With `betas` gone, `workspaceID` and `requestOptions` each move up one place in both `retrieve()` and `list()`.